**Q: Helm MCP tunnel, certificate option change done, old install gone. The new one is still on one replica. Leave it or bump it?**

Either is allowed, since this last step is optional. During a certificate option change on a Claude Enterprise MCP tunnel, the second install's `gateway.replicaCount` is chosen to keep all installs at three tunnel clients (pods and hosts) or fewer. Beside one default install, which has two clients, that value is `1`.

With the first install removed, you can raise the second install's `gateway.replicaCount` to the value that the first install had and apply the change. Use the second install's own name when you do. This step is specific to Helm.